**Why most rows of a multi-organization export fail verification**

Consider a parent organization that exports Access Transparency events for three child organizations into one file and verifies it against the transparency log (beta). The events of two children fail, and the check ends with exit status `1`, because the verifier rejects any event whose `organization_uuid` is not the single organization named for that check. The remedy is three files, one per child, each verified on its own. The command is `axt-verify events FILE`, and the flag that names the organization each time is `--org`.